A mobile developer is about to start a feature with many unresolved choices. She would rather weigh them all together than be interrupted by each one halfway through the build.

An engineer on the Claude Code team solved this with a design-decisions artifact, as Kevin Martin recounts in his December 16, 2026 claude.com article. An artifact is anything Claude makes for you. Before building something with a lot of open design choices, the engineer asked Claude to put every design decision on one artifact. Each had a description, a diagram, an example, and Claude's recommendation with supporting evidence.

The next morning the engineer submitted their picks, overruling Claude on a couple, and Claude started building it in the repo. The artifact had done its job, but the engineer liked the format enough to have Claude save it as a skill they could rerun later.